A client that parses streamed tool input from the Claude API with no error handling can fail in two situations: the server forwarded JSON that it never validated, or the response ended with stop reason `max_tokens` and left a parameter half written. Handling both means gathering the fragments together, wrapping the parse in a guard, and being able to send input that won't parse back to Claude. These precautions apply to clients of fine-grained tool streaming, which delivers tool input as it is generated.